The key that powers a car-wash loyalty app's chat feature seems to have partial admin powers: a call returning organization details succeeds, but listing invites or workspaces fails. Its developer assumes some permission is half-applied.

Nothing is broken. That key is scoped to a workspace, and among the Admin API's `/v1/organizations/*` endpoints a workspace-scoped API key works on exactly one, `GET /v1/organizations/me`. Success there says nothing about the rest.

For invites and workspaces, two kinds of API key are accepted on most Admin API endpoints:

- an Admin API key (`sk-ant-admin...`), created by an organization admin in the Claude Console;
- an organization-scoped API key linked to a user or a service account.

Either goes in `ANTHROPIC_API_KEY`. Neither opens the OAuth-only endpoints (service accounts, federation issuers, federation rules, and writes to telemetry destinations), which demand an `org:admin` OAuth token.